**Q: We're buying a document assistant, and honestly I have no idea what it runs on. How does the claude-for-legal vendor review figure that out?**

It asks. The `vendor-ai-review` skill in Anthropic's claude-for-legal repository gives Claude a set of questions for mapping the vendor's AI stack, meaning the layered services behind the product: "Walk me through the stack — what does [SaaS tool] use under the hood? Is it built on a cloud AI service? Does it call a model provider directly or through a gateway? Does it use a hosted knowledge base?" Once the answers identify the layers, the skill has Claude review the terms at each one, not just at the top. For your document assistant, that means reading beyond the SaaS contract to any gateway, model provider or knowledge base terms underneath it.